The Skilljar import in Claude Academy carries over nearly all of a learner's courses and all of their certificates from anthropic.skilljar.com, Anthropic's old course site. Certificates show up in Academy as completion badges and keep their original dates. One thing is left behind: the learner's place inside a course they hadn't finished does not carry over.